**Question:** Our team has its own way of writing commits and pull requests. I heard Claude Code puts its own git guidance in the system prompt and that there's no way to drop it. True?

**Answer:** Half true. Claude's system prompt in Claude Code does contain built-in commit and PR workflow instructions, but they can be removed. Claude Code 2.1.69 (March 5, 2026) added two controls for that purpose: the `includeGitInstructions` setting and the `CLAUDE_CODE_DISABLE_GIT_INSTRUCTIONS` environment variable. Both exist to take those built-in instructions out of the system prompt, so you can pick the setting or the environment variable depending on how you prefer to configure Claude Code.